**Default time limits for MCP tool calls in Claude Desktop on 3P**

A tool call to an MCP (Model Context Protocol) server in a third-party (3P) Claude Desktop deployment gets 180 seconds in the Claude tab by default, while Code imposes no such timeout. For `managedMcpServers` on the device, time taken by transfers, approvals and forms is excluded, for as much as one hour per call. Local servers that users added have a further rule: thirty minutes with no progress ends the call. These are the behaviors when an administrator has not set `mcpToolTimeoutSec`, a key dating from version 1.37937.0.